**Replacing objects that Helm can't update after `v1alpha1` is gone**

Helm can't update some objects in a self-hosted Claude Managed Agents environment once GKE has dropped Agent Sandbox `v1alpha1`. Clear them with `kubectl -n cma delete sandboxtemplates,sandboxwarmpools --all`, and remove Helm's history with `kubectl -n cma delete secret -l owner=helm,name=cma`. From the server release archive's top directory, run `helm install cma kubernetes/chart --namespace cma -f cma-values.yaml --wait`, followed by `kubectl -n cma rollout restart deployment`, and then patch the owner references. Swap in each environment's namespace, values files, `--set` options, and release name, including in the `name=cma` selector. This sequence is the sandbox chart reinstall.